Rate limits on the Claude API set the maximum number of requests per minute, abbreviated RPM, and the maximum number of tokens per minute, abbreviated TPM. Both measures use a minute as their unit of time. The values are set per usage tier, which is the level of limits that an organization is placed on automatically.